**Marking a roadmap item at risk or blocked**

A blocker and a mitigation plan are what Claude is told to ask for whenever a roadmap item is set to "at risk" or "blocked". Those two values sit among six available statuses, the other four being not started, in progress, completed and cut. The list and the follow-up question come from the status-update operation in roadmap-update, a skill in Anthropic's Product Management plugin.